A technical founder dreads rebuilding her assistant each time a better model appears, and she asks whether some design lets upgrades pay off by themselves. Descript bet on one for Underlord, its video editing agent. Its thesis was that a generalized agent with broad context and low-level tools would let it ride improvements in frontier model intelligence. According to the Descript case study on claude.com, the bet paid off. When Descript upgraded from Claude Opus 4.5 to Claude Opus 4.6, quality metrics improved across the board on offline evals, and the team made no changes to the agent harness, the system built around the model. That result concerns Descript's offline evaluations and that particular upgrade.